**Does Claude's thinking come glued to the front of the answer string? I'm wondering whether I need to parse it out in Rust.**

No parsing is needed. In the Claude API Rust SDK (in beta), extended thinking and the answer arrive as separate entries in `message.content`. Thinking comes as `ContentBlock::Thinking(block)`, with its text in `block.thinking`. The answer comes as `ContentBlock::Text(block)`, with its text in `block.text`. To send reasoning to stderr and the answer to stdout:

```rust
use anthropic::types::messages::ContentBlock;

for block in &message.content {
    match block {
        ContentBlock::Thinking(block) => eprintln!("{}", block.thinking),
        ContentBlock::Text(block) => println!("{}", block.text),
        _ => {}
    }
}
```

The final `_ => {}` arm is always required, since the API can add variants.